**Q: We already have policies tuned in Forcepoint. Do we have to rebuild them for Claude, and will we only see activity from the day we connect?**

No on both counts. Forcepoint's integration extends to Claude Enterprise through the Claude Compliance API, ingesting every conversation, file upload, generated content, and user activity into a unified AI governance dashboard. Security teams can apply their existing DLP (data loss prevention) and DSPM (data security posture management) policies across all Claude interactions, detecting sensitive data exposures, enforcing compliance, and maintaining a complete audit trail. Historical activity is backfilled the moment the connector is deployed.

Before following the Forcepoint setup guide, ask your Primary Owner to enable the Compliance API, since only that role can turn it on for a Claude Enterprise organization.